**We review documentation changes through pull requests. I figured edits to our CLAUDE.md deserve the same treatment. Is that overkill?**

It isn't, and Anthropic advises the same practice. The guide "Scaling agentic coding across your organization" says to treat changes to CLAUDE.md, the project file Claude automatically loads as context in Claude Code, "with the same rigor as documentation updates." It names three occasions for including a CLAUDE.md update in a pull request: when architectural decisions change, when new development patterns emerge, and when team conventions evolve. The guide lists this under the heading "Version control like documentation," among its best practices for using CLAUDE.md files at scale.